**Q: I have a company PowerPoint template and want to see all its slides at once so I can choose layouts. What does the pptx skill use for that?**

The pptx skill in Anthropic's anthropics/skills repository uses a thumbnail script:

```bash
python scripts/thumbnail.py template.pptx template-thumbs
```

It writes a labeled grid of every slide as `template-thumbs.jpg`, split into `template-thumbs-N.jpg` files past 12 slides. Always pass the second argument and name it after the deck. Its default is `thumbnails`, so two decks processed in one directory silently overwrite each other's grids. The script accepts only `.pptx`, which means a `.potx` template has to be copied to a `.pptx` name first. The grid is meant for template analysis only; visual QA needs full-resolution renders.